Every request from Claude to a manufacturer's maintenance-scheduling tools fails, although the certificate upload finished cleanly. The developer had asked the security group for a signing certificate and received one that was issued by the company root. It is the only authority added to the connection.

The symptom matches an intermediate certificate authority (CA), meaning one that another CA signed. An MCP tunnel in Claude Enterprise requires a private, self-signed root, and an intermediate CA doesn't meet that type requirement. The upload step gives no warning: the intermediate uploads without an error, but each request fails when the tunnel has no other CA.

To fix it, the developer needs a private, self-signed root dedicated to the tunnel. Any server certificate that the developer issues must be signed directly by a CA that is active on the tunnel, which means added and not revoked or expired.